**Q: I keep hearing about Claude Code. Is it just a chatbot that suggests code? I'm also nervous about it wrecking my project.**

Claude Code is a coding agent, so it does more than suggest code. It reads your repository, edits files, and runs commands. If you ask about a failing test, for example, it opens the test file itself, follows the code path, proposes an edit, and re-runs the test suite once you approve the change. As for your worry about damage, Claude Code asks for your confirmation before it performs a potentially destructive action. For a change that touches many files, you can also use plan mode, in which nothing is edited until you approve a plan.